Of the two Google Cloud offerings, Claude Models on Google Cloud (Google managed) has the narrower API coverage for interleaved thinking, the feature that lets Claude reason about a tool result before continuing. It lists the Messages API and nothing else. Claude Models on Google Cloud (Anthropic managed) lists the Messages API too and adds Managed Agents, where interleaved thinking is always on as part of adaptive thinking.